Line 35 should have read 36, and line 148 should have read 149 in two places: these off-by-one citations appeared in 3 decoder rows of the inventory for the toml 0.10.2 migration to TypeScript. A labeling error turned up alongside them, where a recursive call to `load` had been described as forwarding to `loads`. Both kinds of mistake were caught by skeptic round 1, the inventory audit recorded in `examples/run1-toml/audit-notes.md` of Anthropic's code-migration-kit-with-claude-code repository.